The Compliance API on Claude Models on Google Cloud (Anthropic managed) records activity events only while it is turned on. Events from a period when it was off go unrecorded, and they can't be recovered afterward. To change the setting for the Anthropic organization that setup creates, open the Claude Console, go to the Compliance page at `platform.claude.com/data-controls/compliance`, and use the **Compliance API** toggle.